**Q: We already host a remote MCP server. How do I wire it into a Claude plugin? And is that file mandatory for every plugin?**

Create `.mcp.json` at the plugin root and reference your server by URL. That adds it to the plugin as an MCP connector:

```json
{
  "mcpServers": {
    "expenses": {
      "type": "http",
      "url": "https://mcp.example.com/mcp"
    }
  }
}
```

Replace the `expenses` name and the URL with your own. No server exists at `mcp.example.com`, so that placeholder fails to connect when you test it.

The file is optional. A plugin that has only a skill leaves `.mcp.json` out entirely. If you include it, keep API keys and other secrets out, because everyone who installs the plugin receives its files.